**From a URI string to a resource in Python**

A Python client for the Model Context Protocol (MCP) that holds a URI such as `docs://documents` turns it into resource content in two steps. It awaits a request on its MCP session, passing the URI wrapped in `AnyUrl` from `pydantic`. Next it picks index 0 of the result's `contents`. The session method that makes the request is `read_resource`, and the client function around it carries the same name:

```python
from pydantic import AnyUrl

async def read_resource(self, uri: str) -> Any:
    result = await self.session().read_resource(AnyUrl(uri))
    resource = result.contents[0]
```